**Worked example: matching a day's finance tasks to Zoho Books plugin tools**

The Zoho Books plugin, listed in the Claude marketplace on claude.com, connects MCP to Zoho Books so that billing and finance workflows can be automated. This example takes a bookkeeper's hypothetical to-do list and pairs each task with the listed tool, or named operation, whose name fits it.

*Review people.* To see contacts, the matching name is `list_contacts`, with `get_contact` for one record and `delete_contact` for a removal. For users, the plugin offers `list_users` and `get_user`.

*Add a new item.* The fit is `create_item`. The other two item tools are `get_item` and `delete_item`.

*Raise a purchase order, then correct it.* The first step matches `create_purchase_order` and the correction matches `update_purchase_order`. Checking the result points to `get_purchase_order`, or to `list_purchase_orders` for the wider view.

*Enter a sales order and remove a duplicate.* Entry matches `create_sales_order`, finding the duplicate matches `list_sales_orders`, and removal matches `delete_sales_order`. Unlike purchase orders, sales orders have no update tool in the listing.

*Tidy up estimates.* Revising one estimate matches `update_estimate`, and discarding another matches `delete_estimate`. Those are the only two estimate tools that the listing names.

These pairings rest on the tool names alone. The listing states that Anthropic does not control which tools developers make available and cannot verify that they will work as intended, and it advises using plugins only from trusted developers.